By default, listing Claude Enterprise invites through the Admin API brings back every state at once (`pending`, `accepted` and `expired`) with the most recent at the top. A tool that cares about only some of them can ask for those alone. For example, to see outstanding invites alongside the ones already taken up, name both states, one parameter each. The filter on `GET /v1/organizations/invites` is called `statuses[]`, and a key with `read:members` can make the request.

```
GET /v1/organizations/invites?statuses[]=pending&statuses[]=accepted
```